**The send gate in `/oc-status`**

The litigation-legal plugin in Anthropic's claude-for-legal GitHub repository includes a skill called `/oc-status`, which drafts weekly status-request emails from in-house counsel to outside counsel (OC), the external firms running a company's matters. The skill does not send those emails. It produces drafts only, and counsel reviews and sends them.

A closing note called the send gate supports that division of labor. The skill tells Claude to append it to every markdown draft, immediately below the email body and above the run metadata. The note is to be stripped before the email goes out. Its text reads:

> This is a draft status email for attorney review before sending to outside counsel. Check for privileged content you did not intend to share outside the engagement circle, factual accuracy, tone, and budget posture. Do not send unreviewed — even routine weekly check-ins can surface theory, strategy, or concessions the sender didn't mean to put in writing.

The note does three things. First, it labels the email as a draft for attorney review. Second, it names four points for the reviewer to check: privileged material that was not meant to leave the engagement circle, the accuracy of the facts, the tone, and the budget posture. Third, it gives a reason for never skipping review. A check-in may be routine, yet it can still put the sender's theory of the case, strategy, or a concession into writing without the sender having meant to.